**What is Cyera? I saw the name on the Claude Marketplace.**

Cyera appears on the Claude Marketplace under the category AI Security Platform, and the listing marks it as powered by Claude. Its tagline reads: "Trust everything your AI can see and do. Secure your agents from the data layer up." The first sentence names two concerns, the data an AI can see and the actions it takes. The second places the starting point for securing agents at the data layer. The product the listing describes in most detail is Cyera Agent Guardian, a control layer that works across Claude environments.